The `--all` flag on `ant auth logout` wipes every profile and every credential from `ant`, Anthropic's command-line tool for the Claude API. It has one narrow role after a privileged login: making sure the privileged profile does not remain active when no other profile exists to activate. Whenever another profile is available, `ant profile activate <profile>` is the right step. For the case with no alternative, run:

```sh
env -u ANTHROPIC_BASE_URL ant auth logout --all
```